**Is `path = "SKILL.md"` fine for an `anthropic_skill` file block?**

It isn't, because the path needs a folder in front. In the Anthropic Terraform provider, `anthropic_skill` publishes a folder of files as a skill, and `path` gives each file's location in that skill. Three layout rules apply. All paths begin with one shared top-level folder. `SKILL.md` lives directly in that folder, with no subfolder between them. The folder is named the same as the `name` in the frontmatter of `SKILL.md`.

For a skill whose frontmatter `name` is `my-skill`, the blocks inside the resource look like this:

```hcl
file {
  path   = "my-skill/SKILL.md"
  source = "skills/my-skill/SKILL.md"
}

file {
  path   = "my-skill/reference.md"
  source = "skills/my-skill/reference.md"
}
```